Suppose the person who controls AWS permissions at a solar-panel installer is away for a week. The developer of its quote-drafting agent needs a recently released Claude model now, but her server can't read the provider's list of models, and saving the agent fails with `model is not supported`.

She doesn't have to wait. On a self-hosted Claude Managed Agents server with `inference.provider` set to `bedrock` or `anthropic`, adding a model entry to the server's settings lets the server use the model without the list.

Two model entry settings deserve attention. She should set `effort_default`, because otherwise the model can inherit an earlier model's default effort level. `system.message` events are off by default for a model newer than the server's release, and `system_message_supported` is the setting to look at before turning them on. The change calls for a restart of the servers.